**Line-by-line commentary: a local PNG becomes a Claude API request (TypeScript)**

The program below asks `claude-opus-5-6` what a file named `image.png` shows. The notes follow it from top to bottom.

```typescript
import Anthropic from "@anthropic-ai/sdk";
import fs from "fs";

const client = new Anthropic();

const imageData = fs.readFileSync("image.png").toString("base64");

const response = await client.messages.create({
  model: "claude-opus-5-6",
  max_tokens: 16000,
  messages: [
    {
      role: "user",
      content: [
        {
          type: "image",
          source: { type: "base64", media_type: "image/png", data: imageData },
        },
        { type: "text", text: "What's in this image?" },
      ],
    },
  ],
});
```

**`import fs from "fs"`** brings in the module that reads the file.

**`fs.readFileSync("image.png").toString("base64")`** loads the bytes and turns them into a base64 string, a text encoding of binary data. The bare path is resolved against the current working directory. In an ES module, `__dirname` is undefined and throws a `ReferenceError`, so the path is not built from it.

**`client.messages.create`** is the ordinary messages call that text requests also use.

**`content: [ ... ]`** is an array here, not a string, because this user message holds two things: an image block and then a text block with the question.

**`type: "base64"`** inside `source` announces that the image travels in the request itself.

**`media_type: "image/png"`** declares the format of the encoded file.

**`data: imageData`** is where the encoded string goes. These three keys, `type`, `media_type` and `data`, belong together in `source`.

**`{ type: "text", text: "What's in this image?" }`** is the question, written as its own block after the picture.